Luis administers a research office's organization in Claude for Government. He remembers pinning some settings for a group in the autumn, and now he can't find the control that did it when he edits settings for a new group.

The control was the lock option. Release 2026.11.19.1 of Claude for Government removed it from an organization's group settings on the **Config** page, with three exceptions that still offer it: the **Allowed connectors**, **Approved plugin sources**, and **Blocked plugin sources** lists.

Nothing Luis saved earlier was lost. Values and locks that were already saved stayed as they were, and he can still remove a saved lock. He should think before removing one outside those three lists, because the group settings there no longer offer the option to lock.